# Worked example: three tickets and one set of gateway logs

An administrator runs Claude Desktop on third-party (3P) through an LLM gateway and has three reports to match against the gateway's logs.

**Ticket 1: one conversation rejects everything, new ones work.** She locates a failed request carrying earlier thinking blocks and reads the provider's response. It says a thinking block is `bound to a different conversation`; an invalid thinking-block signature would have led her down the same path. Comparing it with what the gateway returned for that request, she sees a different error body. A different status code would count equally, and both fall under the gateway requirements for preserved thinking. After she makes the gateway forward the error untouched, the user sends another message in the same conversation and it succeeds.

**Ticket 2: `Authentication failed` in Code after a long wait.** All of this user's Auto mode turns fail, though new Code sessions in **Manual** mode work. The logs show `401` on requests asking for the provider's Auto mode review. Her users sign in through an identity provider, where the session can retry for a few minutes before showing that message. With a static API key, the same `401` would have produced `Credentials rejected` immediately.

**Ticket 3: `Server error` in Code, again only in Auto mode.** Here the review requests were answered with `500` and a `request-id` header, so the session retried for about three minutes first. A task would have displayed `Claude is temporarily unavailable. Try again in a moment.` Had the status been `404`, Code would say `Model isn’t available` and a task `This model isn’t available`.